**Why does my agent hand back a to-do list halfway through the job?**

*I'm new to agents. I gave Claude Fable 5.2 a long task with many steps, and it replied with the remaining items and asked whether to go on. Did I break something?*

Not necessarily, since this is a known behavior of Claude Fable 5.2 that appears with no code change. During lengthy, multistep work it will sometimes close its turn early. That takes three forms: it lists what's left, it offers to keep going, or it halts at a routine obstacle. Look at your effort setting, the parameter that controls thinking depth, because early endings are more frequent at `low` and `medium`. Check for unfinished turns when carrying prompts over from an earlier model.